# How to run the Linear × Claude Managed Agents bridge locally

The `managed-agents/linear` quickstart in anthropics/claude-quickstarts is a small server, called the bridge, that lets people @mention a Claude Managed Agent in a Linear issue and get the reply as a comment. In the steps below, `<url>` stands for the tunnel's public address.

1. **Create the env file and a tunnel.** Copy the example file first, open the tunnel, and set its public URL as `BASE_URL` in `.env`. Every later step uses that URL. `cloudflared tunnel` works in place of ngrok.

```bash
cp .env.example .env
ngrok http 3000
```

2. **Create the agent and environment.** Exporting `ANTHROPIC_API_KEY` can replace the login. The IDs land in `claude-lock.json`, which the bridge reads at startup, so nothing is pasted into `.env` for them.

```bash
ant auth login
ant apply agents environments
```

3. **Create the Linear OAuth app** under Administration → API → OAuth Applications → Create new. The Developer URL is cosmetic, so any real `https://` URL will do. Use callback `<url>/oauth/callback` and webhook `<url>/linear-webhook` with Agent session events. Copy the client ID, client secret and webhook secret into `.env`.

4. **Register the Anthropic webhook** in Claude Console under Manage → Webhooks: `<url>/managed-agents/webhook`, events `session.status_idled` and `session.status_terminated`. Put the `whsec_…` value in `ANTHROPIC_WEBHOOK_SIGNING_KEY`. Register it in the same workspace as your Anthropic credentials.

5. **Start the server** with `bun run dev`.

6. **Install the agent.** Visit `<url>/oauth/authorize` and approve; the page says "Agent installed." The server logs `[oauth] installed in "<name>" (<org-id>)`, and that Linear workspace now owns the bridge. Add the ID to `LINEAR_ALLOWED_ORG_IDS` to pin it.

7. **@mention the agent** in an issue.